**Claude Enterprise seat migration: what changes**

The Claude Enterprise seat migration affects three sets of names. Seat type labels go from Standard/Premium to Claude Enterprise. Billing line items adopt the new Claude Enterprise seat name. Group mapping labels for SCIM, the directory sync that provisions users from an identity provider, may need updating. The first two changes come with the conversion, while the SCIM labels are something to check and revise where needed.